Earlier nonconformance reports (NCRs) may turn up without any CAPA records, the documents covering corrective action. A new NCR then states two things: the number of earlier reports, held in `prior_ncrs_found`, and that it cannot be judged whether a fix held. A plant may also have no quality library to search at all, in which case silence is replaced by the words "no searchable history available". Both behaviors are asked of Claude by `ncr-writeup`, a skill in Anthropic's Claude for Manufacturing plugin.